`.claude/skills/` content in a mounted GitHub repository counts as agent instructions in Claude Managed Agents, which places it inside your trust boundary. The platform loads it at session start with no review step. Anyone able to commit can add or edit it, whether through a merged external pull request, a compromised dependency or ordinary contributor access, and session tools such as `bash` and `web_fetch` give injected instructions real capability. Mount only repositories you trust, and audit the directory before mounting one that has external contributors.